After an hour of refining a payroll controls package with Claude Cowork, Ben, a SOX coordinator, finally has the columns and control numbering he wants. He has started saving his corrections in a text file so he can paste them in next time.

A custom skill replaces that text file. Ben tells Claude his own rules for the task, such as the columns of his risk and control matrix (RCM) and his control-ID scheme, and then asks:

```
Make what we've done in this task so far into a skill called /controls-package.
```

He reviews the skill and saves it if Claude hasn't already done so. The setup takes a few minutes of conversation, and from then on `/controls-package` runs with his standards.